**`setMode` to `bypassPermissions` from a Claude Code hook**

`bypassPermissions`, when a hook requests it through a `setMode` entry in `updatedPermissions`, only applies if the session started with bypass mode already available. That means one of:

- `--dangerously-skip-permissions`
- `--permission-mode bypassPermissions`
- `--allow-dangerously-skip-permissions`
- `permissions.defaultMode: "bypassPermissions"` in user, `--settings`, or managed settings

It has no effect if `permissions.disableBypassPermissionsMode` disables bypass mode or if the session started in restricted mode. Claude Code never saves it as `defaultMode`.